Three jobs sit behind a search in Anthropic's Enterprise Search plugin: turning a question into targeted searches for each connected tool, knowing which MCP sources are available, and merging what the tools return into one answer. The plugin has three skills, one for each job. In the same order, they are named Search Strategy, Source Management and Knowledge Synthesis.